**I'm only automating a desktop with Claude, no browser. How many constructor settings do I have to learn?**

Three. The computer toolset class, in beta in the Python and TypeScript SDKs, accepts these and no others:

- `configs` sets which members (the toolset's individual tools) are enabled.
- `confirm` is the callable that approves or refuses each call.
- `tool_configs` (`toolConfigs` in TypeScript) holds fields for the `tools` entry, such as `cache_control`.

The browser toolset class takes the same three, so what you learn carries over. Pay attention to `confirm`: a driver that implements `type`, `key`, or `hold_key` must have one, or the constructor raises a configuration error, unless `configs` turns those tools off. With no `confirm`, the SDK runs every call, clicks included.